**Making Claude Cowork reuse your vendor review standards**

Explaining deal-breaker controls and a preferred memo format takes a few minutes of conversation, and that work can be kept for later reviews. After stating the rules during a vendor review, ask Claude to capture the task: "Make what we've done in this task so far into a skill called /vendor-risk." Look over what Claude produces and make sure it is saved, doing that yourself if needed. The result is a custom skill of your own.